**`<do_not_act_before_instructions>`: the full sample text**

`<do_not_act_before_instructions>` encloses prompt text that makes current Claude models, including Claude 4.6 and later, more hesitant. With it, Claude meets ambiguous requests with information, research and recommendations, and it holds edits until the user asks for them. It fits applications where action should follow only an explicit request.

```text
<do_not_act_before_instructions>
Do not jump into implementation or change files unless clearly instructed to make
changes. When the user's intent is ambiguous, default to providing information, doing
research, and providing recommendations rather than taking action. Only proceed with
edits, modifications, or implementations when the user explicitly requests them.
</do_not_act_before_instructions>
```